The Context section of `.claude/commands/commit.md`, a Claude Code slash command in the claude-agent-sdk-python repository, pulls in the state of the git repository. It does so with an exclamation mark followed by a command in backticks, used four times:

```
## Context

- Current git status: !`git status`
- Current git diff (staged and unstaged changes): !`git diff HEAD`
- Current branch: !`git branch --show-current`
- Recent commits: !`git log --oneline -10`
```

Claude is then told to base its commit on these changes.